# Troubleshooting: Claude Code rejects requests for a model that appears in the picker (Claude Enterprise)

**Symptom.** A developer in a Claude Enterprise organization selects a model or effort level in the Claude Code CLI. The option is visible, but requests that use it are rejected.

**Likely cause.** An admin has restricted that model or effort level, and the developer runs a CLI older than 2.1.199. Effort level is how much thinking Claude applies to a response. Earlier CLI versions keep listing restricted options, and requests that use them are rejected.

**Checks for the admin**

1. Confirm the developer's Claude Code CLI version, and have them move to 2.1.199 or later.
2. Open Organization settings > Roles, select the developer's role, and go to the Models tab. It holds model access, an optional effort cap for each model, an optional default model for the role, the default effort level, and the "Always start with the default model and effort level" switch.
3. Review Organization settings > Models, where model configuration for the whole organization is managed.

**What the developer can do now.** Go back to the organization's default model, which is the advised starting point for anyone unsure what to pick. If the organization uses the Anthropic recommended default, that is Opus in Claude Code and Claude Cowork, and Sonnet in chat and the unified Claude experience. Switching models mid-conversation is possible when more depth is needed.

**A related report: "the restriction isn't applied."** Ask which product the person was using. Model access and effort restrictions are enforced across most Claude products, among them chat on web, desktop and mobile, Claude Cowork, and Claude Code. Claude in Chrome and Claude Security don't support them yet.